`prompts/05-survey-build.md`, the Step 4 survey build prompt in Anthropic's Claude Code Migration Kit, sets out what Claude reports to the human. Claude is told to stop and show the round-over-round error counts. The report must end with an estimated duration for the next step, Step 5, which the prompt describes as "hello world, then smoke." The estimate is given in both wall-clock minutes and active-attention minutes and is drawn from the rounds that Claude just timed.